The `/skills` command in Claude Code is the way to check that the Instrument Data to Allotrope skill was installed. After unzipping the skill into its own folder inside `~/.claude/skills/`, start Claude Code and run:

```
/skills
```

Look through the output and confirm that `instrument-data-to-allotrope` is listed among the skills.